The runbook at a cinema chain says to add extra machines "from the original server." After a switch in how certificates are issued for Claude's showtime tools, that original server is gone, and the developer has machines waiting to rejoin.

On a Claude Enterprise MCP tunnel, a certificate option change makes the second install the first host, the one that added hosts are added from. This applies to two groups. Hosts that stayed with the first install are removed and added again from the second install. Hosts that were removed earlier, either to stay within three tunnel clients (pods and hosts) or to allow early removal of the first install, also use the second install as their first host.

Add those earlier-removed hosts back only if the second install has passed the setup page's tool call test.